A developer productivity engineer maintains a shared Claude skill and cannot tell how colleagues use it in practice or where it falls short. If her team saves session transcripts, Anthropic's "The path to an AI-native SDLC" (December 17, 2026) suggests pointing Claude at them and asking how engineers actually used the skill or workflow she wants to evaluate. Claude can pull out the tasks people gave it, the places where they corrected it, and which models, settings and costs were involved. The corrections make good test cases for an eval set, which the article defines as test cases that define correct results for a team. The method depends on the transcripts having been saved.